An admin who searches the exported spend file for a claude.ai project by name, hoping to find its ID for the beta project tag endpoints, won't get a match when the project isn't open to the entire organization. The CSV from the spend by project or tag page under **Organization settings** withholds those names. Where the name would be, it shows **Private project**.